The `@tool` decorator in the Python Claude Agent SDK accepts a simple dict schema that maps names to types, such as `{"latitude": float}`, but that form requires every key. An optional parameter therefore needs the full JSON Schema form, which the decorator also accepts. Leave the parameter out of the schema's `required` list so Claude can omit it, then read it in the handler with `args.get()` to fall back to a default:

```python
# Schema: 'hours' is listed in "properties" but not in "required"
"required": ["latitude", "longitude"],

# Handler
hours = args.get("hours", 12)
```